"Just right" context, in the Claude Academy course AI Fluency for Scientists (beta), gives Claude the question, the model system and the method. The course's example reads: "I'm a postdoc in an academic lab and my work focuses on why breast tumors stop responding to hormone therapy, using patient-derived organoids and live imaging." With this, Claude can judge what is relevant, and it can still find something the person wouldn't have searched for.